A platform administrator runs Claude Code sessions on the company's own machines with the self-hosted runner. One repository defines a custom agent called `Explore`, restricted to a few tools and a small number of turns. After an upgrade, those restrictions stop having any effect.

The name is the cause. Claude Code 2.1.349 (December 16, 2026) made a breaking change to the self-hosted runner: sessions without workspace trust ignore a repository's agent that is named like a built-in one, such as `Explore`. The agent's tool limits and turn limits are ignored along with it.

His sessions run without workspace trust, so he renames the agent to something that no built-in agent uses, for example `repo-scout`. He then looks through the other repositories served by the runner for agents whose names match a built-in one.